**Test plan: acceptance checks for a Compliance API exporter**

These checks apply to a client that exports the Activity Feed and session transcripts from the Claude Compliance API.

**Check 1: the exporter expects no server-side total.** Search the code for a read of `total_count` or of a checksum on list responses. The list endpoints return neither, so any completion logic built on them is a defect. The traversal ends when `has_more` is `false`, and the proof of completeness comes from the exporter's own records.

**Check 2: a finished run leaves a full attestation entry.** After a run, the log must contain five values:

- the cursor at which the traversal started
- the terminal `last_id`
- the count of exported records
- the timestamp of the run
- the `request-id` of the final page

**Check 3: a retry creates no duplicates.** Interrupt the exporter partway through storing a page, then retry. The Activity Feed is at-least-once, so already-stored activities may be delivered again. Pass if each activity `id` appears once in the store.

**Check 4: transcript validation matches what transcripts carry.** Run the exporter on one local session (on a user's machine) and one remote session (in the cloud). It must accept transcripts made only of user prompts, assistant responses, and tool activity. It must not flag a transcript as truncated for lacking thinking blocks, images or other binary content, tool definitions, or MCP server configuration, since the Compliance API omits these from both session types.